Ravi notices that a plugin in his retail company's Claude Team organization shipped with a configuration file containing a warehouse system password. He has uploaded a clean build and assumes the problem is solved.

It isn't, because Claude's **Organization settings** keep every version of a plugin. Neither uploading a fix nor reverting to an earlier version removes a file. Ravi's first step is changing the password, since people may already have a copy; the same goes for a key. Next, the plugin must be deleted and added again, which is what removes the file. If the plugin's folder is or was inside another plugin's folder, he deletes and re-adds that outer plugin afterward, because its versions include the inner plugin's files. This holds on both Team and Enterprise plans.